**Q: Repeat order, part number only, no drawing or 3D file. What does the claude-for-manufacturing geometry estimate look like?**

There isn't one. The contract's `geometry_path` value for this case is `none`, meaning no geometry in the package, and the case it describes is a repeat part named by number only. No geometry estimate is produced for such a line.

The line can go two ways from there. It can be priced from its routing or its actuals after Gate 3, the same gate that `quote-build` waits for before deriving hours. Otherwise a question goes back to the customer.